**The Kotlin LSP Plugin for Claude Code**

Kotlin LSP is a plugin listed in the Claude plugin marketplace. It supplies Claude Code with a Kotlin language server, a program that analyzes source code in one language and reports what it finds to a development tool. The listing summarizes the plugin's purpose under three headings: code intelligence, refactoring and analysis.

The engine behind the plugin is JetBrains' official Kotlin Language Server, and the plugin draws on technology from IntelliJ IDEA. The marketplace listing describes the result as "IDE-quality code intelligence," where IDE stands for integrated development environment. Two kinds of file receive this support: Kotlin source files, which end in `.kt`, and Kotlin script files, which end in `.kts`.

The key features named in the listing can be sorted by the work they support.

For reading and understanding code, the plugin offers semantic highlighting, documentation hovers and navigation. Navigation reaches Java sources as well as Kotlin sources.

For writing and checking code, it offers code completion and on-the-fly diagnostics, meaning that problems are reported while the code is being worked on.

For changing existing code, it offers code actions with quickfixes and inspections, import organization and rename refactoring.

That makes eight listed key features in total, all delivered to Claude Code through the JetBrains language server.